**Q: I work in regulatory affairs and know 510(k), De Novo and PMA well. Which FDA sources does the Clinical Trial Protocol skill in anthropics/healthcare consult for each?**

Each of the three device pathways gets one database and one regulation in the skill's resource table. For the 510(k) pathway, the 510(k) Database serves for searching for predicate devices, and 21 CFR 807 Subpart E for understanding 510(k) requirements. The De Novo pathway pairs the De Novo Database, used for finding novel device precedents, with 21 CFR 860.260 on the De Novo process. On the PMA (premarket approval) pathway, the PMA Database is for researching Class III approvals and 21 CFR 814 covers PMA requirements.